An example, as `CLAUDE.md` in Anthropic's `anthropic-sdk-rust` repository defines it, is a runnable program against a real backend. It uses only the public API, reads its credentials and configuration from the environment, and contains no debug output or workarounds. The guide says that a new public helper, meaning hand-written public code built on the generated client, usually comes with an example.